**I'd like Claude to look up a colleague by name and tell me who their manager is. Which permissions does the local Microsoft 365 connector for Claude Desktop need?**

It needs two optional scopes. `People.Read` enables people search, which resolves a name to a user before starting a Teams chat. Results include each person's phone numbers, department, office, and company. `User.Read.All` adds each person's manager to those results.

`User.Read.All` has no effect without `People.Read`, so listing it alone gets you nothing. It also requires tenant-admin consent, granted in Microsoft Entra before the scope is listed, and Claude Desktop 19.9903.0 or later, since an earlier version rejects the whole connector entry. An administrator lists both in the entry's `scope` field, along with the standard scopes to keep.